Four events allow Claude to call an investment platform's tools directly before an alternatives brief is written: a dispatch error, a refusal at the concurrent-subagent limit, a `CANNOT CALL` return, and a read still missing when the turn would otherwise end. Each is something a `source-extract` dispatch did, so a platform that was never dispatched has nothing to finish. Reading inline instead of dispatching, before dispatching, or to check a client's name is forbidden. Platform, tools and schema stay unchanged, and the output is treated like a returned block. The rule comes from the alts-brief skill of Anthropic's Claude for Financial Advisors plugin.